**Claude Sonnet 5 shipped in June 2026, so it knows about events up to then?**

No, the release date and the knowledge dates are separate. Claude Sonnet 5 was released on June 30, 2026, but its reliable knowledge cutoff is January 2026, and its training data cutoff is January 2026 as well. The reliable knowledge cutoff marks the date through which a model's knowledge is most extensive and reliable. For Claude Sonnet 5 the two cutoffs fall in the same month, so January 2026 is the date to plan around. If your application depends on developments after that month, supply the information in the prompt.